**`web_fetch` and URLs already seen in the session**

`web_fetch` in Claude Managed Agents (beta) has a condition on the URL itself: the tool opens a URL only after that URL has appeared in the session. This rule is additional. The tool's own domain list and the organization's web search and web fetch settings in the Claude Console still apply, and so do the environment's allowed hosts in a `limited` cloud environment.